**After enabling the egress gateway, I noticed that our self-hosted Claude Managed Agents server has something on port 8410. What is it, and is it bound to localhost?**

That is the server's second listener, and its sole client is the egress gateway. It serves nothing else. The address comes from `egress.gateway_listen` (`CMA_EGRESS__GATEWAY_LISTEN`), whose default value is `:8410`.

It isn't limited to localhost. The default listens on all interfaces, so change `egress.gateway_listen` if you want a different address.

Sandboxes use a separate address. They reach the gateway's proxy port at the `host:port` in `egress.gateway_proxy_address`. Set `egress.gateway_listen` only when `egress.gateway_enabled` is `true`, since otherwise the server doesn't start.